A rep adding a record to a sequence in Common Room often sends a CRM or record-creation action along with it. The destination name tells them apart: `addTo…Sequence` marks a sequence, whereas `exportTo…` and `create…Prospect` mark record creation. By default only the sequences are counted, and the user can ask for something different. This is the rule of the Common Room plugin's roi-attribution skill, which learns the names in use from an `actions` query by `["sepDestination"]` with `repMetrics: ["recordsAddedToSep"]`.